`vault_ids` and `budget` both have to be settled at CreateSession (`POST /v1/sessions`) in the Claude Managed Agents beta. The first identifies the session's vaults, the resources that hold credentials. It is create-only, and UpdateSession (`POST /v1/sessions/{session_id}`) rejects it. The second is the session's cost cap, with its amount in cents ("500" is $5). A budget set at creation can later be changed or removed, but one can never be added to a session after creation.